**I'm new to patents and about to read my first triage memo from the claude-for-legal IP plugin. What will I see at the very top, before any of the patent details?**

After the header and title comes a disclaimer that the memo is not a freedom-to-operate (FTO) opinion. The `fto-triage` template in Anthropic's ip-legal plugin states that a formal FTO opinion requires a comprehensive search, full claim construction and element-by-element infringement analysis by registered patent counsel. It says that patent infringement is strict liability, that willful infringement triples damages, and that a "no obvious blocking patents" result does not mean the product is clear. A rating line follows, with a one-sentence reason:

```markdown
**Triage result:** [GREEN / YELLOW / RED — one sentence why]
```